An administrator reviewing the updated consent set for Claude's Microsoft 365 connector will find write permissions in it, yet the connector uses them only when write tools are enabled. A smaller group handles sign-in and identity for work or school accounts: maintaining access to data (`offline_access`), viewing the email address (`email`), viewing basic profile information (`profile`), signing in with an organizational account (`openid`), and signing in and reading the user profile (`User.Read`). Those five are the connector's basic permissions.